**Larger Claude models on hard, multi-step work**

A larger Claude model costs more per token, but on harder multi-step work in Claude Code it reaches the same quality bar in fewer steps, while a smaller model grinds toward the limit of its ability and burns iterations. Lydia Hallie's July 7, 2026 article concludes that, on tasks that genuinely stretch the smaller model, total cost per task can come out lower with the larger one. More importantly, in her view, the larger model can complete tasks the smaller one cannot even at the highest effort settings.